Friends keep asking a novelist whether she is for or against AI, and neither answer feels true. She is comfortable with it for some chores around a manuscript and unwilling to let it near the sentences themselves. She has started to suspect that she is simply inconsistent.

Claude Academy's AI Fluency for Creative Work course treats her question differently. One of its key takeaways is that there is no single position on AI usage; the decision is made at the level of mode and task, meaning the mode of work she is in and the particular task in front of her. She does not need one ruling for her whole career. In the "Putting It All Together" lesson she decides the role AI plays across her modes of work, and different pieces of work can land at different outcomes.